Reading a request before it leaves and altering a response before the application sees it are both possible without leaving the Anthropic SDK. Code placed in this position executes ahead of the HTTP client's send and again once the HTTP client has the response in hand. It may simply look at what passes through, or it may substitute a different request outbound and a different response inbound. The SDK calls this hook middleware, and interceptor is another name for the same thing.